The spend limits features of the Claude Enterprise Admin API are available to Claude Enterprise organizations. Using them starts with an Admin API key that has the spend limits scopes, and the organization's Primary Owner is the person who creates that key. The features cover member spend limits and requests for higher limits.